`ValueError` in the streaming Python tool runner

`ValueError` is the exception that signals unparseable tool input when the Claude API's Python beta tool runner, `client.beta.messages.tool_runner(...)`, runs with `stream=True`. It surfaces while the caller iterates the per-turn stream. The runner never calls the tool function on input it cannot parse, so the handler belongs around the `for ... in runner` loop.

```python
runner = client.beta.messages.tool_runner(..., stream=True)
try:
    for stream in runner:
        for event in stream:
            print(event.type)
except ValueError:
    ...  # restart a new runner from mirrored history
```